`POST /v1/organizations/plugin_marketplaces/{marketplace_id}` sets the default installation setting for the plugins in one marketplace, where an installation setting determines who can use a plugin. It belongs to the Claude Enterprise Plugins API and needs a marketplace ID in its path. Two reads support it:

```http
GET /v1/organizations/plugin_marketplaces
GET /v1/organizations/plugin_marketplaces/{marketplace_id}
```

The first is how a marketplace's ID is found, and the second looks up a single marketplace.